**From a page listing to an action**

After seeing the line `button "Search" [ref_4]` in a tool result, a supported model such as `claude-sonnet-5-5` can press that button without knowing its position. It sends a `left_click` with this input:

```json
{ "target": { "type": "ref", "ref": "ref_4" } }
```

Such bracketed tags are element references, and the Claude API's browser use tool gets them from two members: `read_page` and `find`. Other clicks, `hover`, `scroll_to`, `form_input` and `file_upload` accept them too, and `read_page` takes one as `ref` to read a subtree.